No conversion step is needed when data already has a content type attached, because the Anthropic TypeScript SDK reuses that type for the upload. This applies to two kinds of object passed directly as `file`: a web `File`, whose type can be set at construction, and the `Response` returned by the built-in `fetch`, as in `file: await fetch("https://somesite/file")`. The method that receives either one is `client.files.upload()`.

```typescript
const note = new File(["my bytes"], "file.txt", { type: "text/plain" });
await client.files.upload({ file: note }); // sent as text/plain
```